# The `scribe` skill in the Zoom plugin for Claude

The partner-built Zoom plugin for Claude, kept in Anthropic's knowledge-work-plugins repository on GitHub, helps with planning, building and debugging Zoom integrations. One of its skills, `scribe`, is a background reference for Zoom AI Services Scribe, which turns media files into text. Its front matter includes these lines:

```yaml
name: scribe
user-invocable: false
```

The skill is meant to be used after a request has been routed to a transcription workflow. It applies when the work involves uploaded or stored media, Build-platform JWT (JSON Web Token) auth, fast mode transcription, batch jobs or the design of a transcript pipeline.

Five topics make up its coverage: synchronous transcription of a single file, asynchronous batch jobs, browser microphone pseudo-streaming through repeated short file uploads, batch status updates delivered by webhook, and the generation of Build-platform JWTs along with credential handling. Among its listed triggers are "zoom scribe", "transcribe audio file", "transcribe video file", "batch transcription", "fast mode transcription" and "build platform jwt".

A routing guardrail sets the skill's boundaries. Claude is told to send requests for transcribing uploaded or stored media to `scribe` first. Live meeting media that involves no file upload or batch job goes to the plugin's `rtms` skill, which handles real-time media. The skill also notes that Scribe exposes no documented real-time streaming API surface, so a request for actual live stream ingestion, low-latency continuous media or server-push media transport belongs with `rtms` too.

Two further skills can be chained. The `rest-api` skill supplies the Zoom REST API inventory for AI Services paths, and the `webhooks` skill is an optional addition for webhook signature patterns or generic HMAC receiver hardening.